**`headersHelper` on a managed MCP server (Claude Desktop on 3P)**

`headersHelper` is a key on an entry in `managedMcpServers`, the list of MCP connectors that an administrator deploys to users' devices in Claude Desktop on 3P. Its value is an executable that prints the request headers to stdout as a flat JSON object. The key has no default. It is the way to send a token in a request header, because the entry's `headers` key is meant for values that aren't secret.

```json
{
  "name": "ticketing",
  "transport": "http",
  "url": "https://tickets.example.corp/mcp",
  "headersHelper": "/opt/corp/bin/corp-sso-token"
}
```

The path shown here is for macOS and Linux devices.